**Briefing: components of the Tinydot plugin, with a focus on content and customization**

The Tinydot plugin for Claude, listed in the Claude marketplace, is built for work on tinydot sites. Its inventory is short:

| Component type | Included |
|---|---|
| Connector | Tinydot, connecting to mcp.tinydot.com |
| Skills | tinydot-content, tinydot-sites |
| Slash commands | /customize, /draft, /edit, /import, /review, /sites |

**The content skill.** Any tinydot content editing or publishing task activates tinydot-content. Its stated scope runs across sites, pages, markdown content, wikilinks, embeds, frontmatter (the metadata block at the head of a markdown file) and site customization.

**Changing how a site looks and is set up.** Customization also has a command of its own. With /customize, a user alters a tinydot site's settings and look, and the change lands in one of two files depending on what is being adjusted:

- settings.json covers menus, lists and pages.
- The frontmatter of the root index.md covers the colors of the site's template.

A request to rework a menu therefore concerns settings.json, while a request for different template colors concerns the root index.md. Frontmatter and site customization both fall within the subjects that tinydot-content is meant for.

**Starting from a site that lives elsewhere.** Content need not begin inside tinydot. When the material sits on an external website, /import is the command that brings that website into a tinydot site.